File contents appear in just one kind of Claude Enterprise export: the organization export run by the Primary Owner, which is worth keeping as an archive even though it lacks the Word, Excel, PowerPoint, and PDF files Claude created. Individual users' exports contain no file contents at all. An imported chat therefore retains messages mentioning an attachment while the attachment itself is missing, and project knowledge files are absent too. Re-adding the original files is the user's job after importing into Claude Desktop on 3P, the name for Claude Desktop on a third-party provider.